Routine operational incidents can often be handled with less manual intervention when SRE and DevOps teams build agents to help diagnose and address common issues, according to Anthropic. The same account keeps people involved where problems are complex, saying that human oversight stays important there. Anthropic's name for this use of agentic coding is incident response assistance, one of four common applications in its article "How to scale agentic coding across your engineering organization."